Tomás has just launched a contract-summary agent for his real-estate startup and wants a clear record of what now exists in his account. The `/wrap-up` skill in the anthropics/launch-your-agent repository provides the close for a Claude Managed Agents build. It congratulates him, reopens the overview page, and shows a primitives recap table covering what each primitive is, what was set and its live ID, together with the run log. It then offers 1–2 extensions tailored to his use case. A hygiene sweep runs quietly, fixing issues silently and surfacing only what he must act on. There are no cost notes unless he asks. The dashboard and recap always show the full model slug, for example `claude-opus-5-5`, never just "Opus-class".